Transparency, safety and responsible AI development, not a benchmark result, drew one of Anthropic's earliest enterprise customers to work with it, according to that customer's CTO, Joel Hron. He pointed to Anthropic's approach to building enterprise AI as the deciding factor. The collaboration first proved itself with deep research in legal, built jointly by both companies. As Anthropic's July 8, 2026 article recounts, the customer was Thomson Reuters.